**Q: Does a participant need to meet every inclusion criterion, or is most of them enough? Asking about the clinical-trial-protocol skill's template.**

Every one. Section 5.1 of the NIH/FDA protocol template in the clinical-trial-protocol skill (Anthropic's anthropics/healthcare repository) defines inclusion criteria as characteristics that define the population under study, those that every potential participant must satisfy to qualify for study entry. The template tells authors to state that individuals must meet all of the inclusion criteria to be eligible, and then to list each criterion. Its customizable example opens with this sentence: "In order to be eligible to participate in this study, an individual must meet all of the following criteria:"